After replying No to the end-user question in the Claude Console, with Enterprise Frontier Safeguards (EFS) selected, you need the resulting profile's ID so that requests can carry it. For a Claude Platform application that had no approved user profile, that reply creates or selects one for the whole application, and the profile bears the non-promptable mark. Anthropic's approval comes separately. To get the ID, open the **User profiles** page in the Console and copy it from there.